**Plugins from developers with a verified identity**

When Anthropic has verified the identity of a developer, the plugins that come from that developer are called verified plugins in the Claude marketplace. A listing shows this in its developer tier field, with the value "Verified". One plugin that displays this tier is Pagespool's tool for auditing a site's search engine optimization, named Website SEO Audit.